An inside sales rep sounds stiff on the phone because he reads his prepared text line by line, and he often talks for two minutes before asking for anything. The call script format in the Common Room plugin's compose-outreach skill is meant as a guide, not a word-for-word read. It has three parts, each with its own time allowance:

- **Opening:** 10-15 seconds
- **Value Bridge:** 20-30 seconds
- **Ask:** 10 seconds

The Opening gives his name and company and the specific reason for calling, which the skill's formats guide calls the hook. The Value Bridge explains why the call is worth the prospect's time right now. The Ask is one low-friction request. With those timings in mind, he can speak from the three parts in his own words.